**Three situations for past jobs in a quote-build estimate**

In the Claude for Manufacturing plugin, the quote-build skill calls an earlier similar job with a known price a comparable, and ranks it as the fastest sanity check an estimator has: "we made something like this last year for $X." The search runs in a fixed order, beginning with the same part number and moving on to parts that are similar in material, process and size. What Claude then shows depends on the situation.

| Situation | What Claude shows | What it avoids |
|---|---|---|
| A comparable is found | What made it comparable, and how the new job differs | Presenting it without its differences |
| No comparable exists | A clear statement of that, with hours from the hours ladder | A confident number built on nothing |
| A required rate is unset | Prior sales as history, one order per line | Extending them by the requested quantity or heading them "unit price" |

In the first case the differences matter because a bare comparable misleads. The skill's example is a job for the same part at half the quantity, with a different finish and a material market eighteen months older. That is not the same job, and the estimator needs those four facts to weigh it.

The second case, a genuinely new part, falls back on the hours ladder in `hours-ladder.md`, the ranked list of bases for estimating an operation's hours. Rung 3, hours from the confirmed geometry estimate, applies where such an estimate exists, and rung 4, first principles, only where nothing better is available. Each operation is labelled with its rung, names what would firm it up, and keeps setup and run hours separate.

The third case arises when a labor, burden or margin rate the quote needs is not on file.